**Q: Am I right that an Anthropic MCP tunnel only needs egress firewall rules and no inbound ones?**

Yes. An Anthropic MCP tunnel connects Claude to an MCP server inside your private network, and no inbound ports are opened on the host. According to the preflight step of the mcp-tunnels plugin's `/create-docker-mcp-tunnel` command, the host needs outbound access to two destinations:

- `api.anthropic.com:443`
- the tunnel edge, at `198.41.192.0/19` and `2606:4700:a0::/44`, on port 7844

For the tunnel edge, port 7844 must be reachable over both TCP and UDP, so write the egress rules to cover both protocols.